WisdomAI's listing in the Claude marketplace makes a claim about every answer the plugin gives: each one is grounded in governed definitions, enterprise data and visible sources. The listing draws a conclusion from that grounding, saying it makes an answer "trustworthy enough to run your business on." This is the listing's own description of the WisdomAI plugin.